**I maintain our Claude Desktop JSON config. Where do helper script arguments, the Foundry base URL and the scheduled tasks switch go?**

All three shipped in Claude Desktop v2.110.0 (2026-09-15). Helper script arguments use the MDM key `inferenceCredentialHelperArgs`, a string array, which is `inference.credential.args` in JSON. The Azure AI Foundry base URL uses `inferenceFoundryBaseUrl`, a string, which is `inference.baseUrl` in JSON, directly under `inference` and not inside `credential`. Allowing scheduled tasks uses `scheduledTasksEnabled`, a boolean, which is `workspace.scheduledTasksEnabled` in JSON.

```json
{
  "inference": {
    "credential": {
      "args": ["<string>"]
    },
    "baseUrl": "<string>"
  },
  "workspace": {
    "scheduledTasksEnabled": "<boolean>"
  }
}
```